**Q: How far back does Claude for Manufacturing's `data-consolidate` skill keep repairs and receipts once I narrow the date window?**

It keeps them for the Plant context's lookback if one is set, otherwise 180 days before the window start, stated as a default and not plant-set. This covers reference history: `purchase_orders` and their receipts, `maintenance_work_orders`, `ncrs` (nonconformance reports) and `lots`. These rows are labelled as history in the report and never counted in the window's totals.

A record is never put in Class 7, the out-of-window class, because narrowing removed the history that explains it. An earlier material receipt is how a heat (a batch of material) is traced to the work orders it fed, and a June repair is how an August breakdown is read.